**Checklist for moving a Claude Opus 4.8 application to Claude Opus 5**

An application that already runs on Claude Opus 4.8 does not need its prompts rewritten first. Claude Opus 5, a model built for enterprise work and complex agentic coding and especially strong on long-horizon agentic tasks, performs well out of the box on existing Opus 4.8 prompts. The migration work goes into the few places where old tuning may no longer fit.

1. **Run the current prompts unchanged.** This gives a baseline for each later adjustment.
2. **Sweep effort again.** Effort is the setting that governs how much the model thinks, and a sweep means running your evals at several levels and comparing the results. A default inherited from a prior model should be retested in this way. Begin at `high`, which is the Claude Opus 5 default, and move up to `xhigh` for demanding coding and agentic work.
3. **Retest vision workarounds.** Claude Opus 5 is strong at understanding charts, documents, and diagrams, and at visually replicating UIs and frontends. Prompt text that was added to compensate for an earlier model's image handling might now be unnecessary, so validate each workaround again before keeping it.
4. **Look at reply length.** By default, user-facing responses from Claude Opus 5 run longer than those of prior Opus models. A lower effort level is not a dependable remedy, because it can cut the volume of thinking without reliably shortening the text that the user sees. If the product needs shorter replies, the prompt has to ask for them explicitly.

Steps 2 and 4 are easy to confuse: the sweep settles how much Claude Opus 5 thinks, while the length of its visible answer is set in the prompt.